**Retrying is off the table for my failed Compliance API project delete. What are the next steps?**

This applies when a project or file delete in the new projects experience returns a 503 with the error code `deletion_not_run` or `organization_data_location_unknown`. Start by finding out whether the project still exists. The failed request deleted nothing, yet an earlier call might already have deleted the project.

If the content is still there and you need it deleted, contact your Anthropic representative. Include the value of the `request-id` header from the failed response.

Confirm first that retrying really is ruled out. The `x-should-retry` header is always `false` for `organization_data_location_unknown`, but `deletion_not_run` can carry `true`, in which case you retry with exponential backoff.